A house cleaner is about to launch an ad with a set price for a first visit. The ad links to her website's home page, which talks about her team and service area but lists no prices anywhere.

The ad copy reference in the ad-manager skill, part of Anthropic's Small Business plugin, flags this mismatch. One of its rules is to match the ad to the landing page, the page people reach after clicking. Its example is an ad promising USD 89 that lands on a page with no price, which it calls "the fastest way to waste a budget." For the cleaner, the ad and the page need to agree before she spends: if the ad names a price, the page it leads to should show that price too.